Explicit state handles, the identifiers that SEP-2567 (created 2026-03-11) recommends for cross-call state, add nothing to the Model Context Protocol (MCP) itself. MCP gains no `handles/*` method, its schema gains no handle type, and the wire format has no notion of a handle. From the protocol's point of view, a value like `bsk_a1b2c3` is a string appearing in a tool result and later in a tool argument. It cannot be told apart from any other tool data.